**Working with sales orders and estimates in Zoho Books**

Sales orders get create, list and delete operations in one Claude marketplace tool list, and estimates get update and delete operations. For sales orders the names are `create_sales_order`, `list_sales_orders` and `delete_sales_order`; for estimates they are `update_estimate` and `delete_estimate`. These five tools are supplied by the Zoho Books plugin on claude.com. Anthropic states on that page that it cannot verify the tools won't change.